# Why Claude skips approval for some tools after a skill is invoked

In Claude Code, Claude may use certain tools with no per-use approval once a particular skill has been invoked, while the remaining tools still follow the usual permission settings. That temporary access comes from the skill itself, which names the tools in its `allowed-tools` field. A skill delivered by an MCP server gets no such grant, since Claude Code disregards the field in that case.